Analyzing pages, features, and events from within Claude is one of the things that a connection to Pendo makes possible. Querying how users behave is another, and so is reaching the metadata held for visitors and for accounts. All of these come through the Pendo connector in the Claude marketplace, which exists to bring product analytics and behavioral data to AI environments.